**Thread flipped to `running`, then idle again, and the agent said nothing**

*I answered one of three pending calls in Claude Managed Agents with async tools. Did something break?*

Nothing broke. With async tools (beta, header `managed-agents-2026-04-01`), answering the last call that waits on you moves a thread from `requires_action` to `running`, but other input can do it sooner, while calls are still waiting. That input can be:

- an answer to just one call
- an accepted message
- a message from inside the session, such as a subagent's reply
- an update that removes a waiting call's tool

After such a move, the thread can go idle again with no response from the agent, which is what you saw.